**Templates for contract review, regulatory scanning and renewals**

A legal team that needs to review contracts, follow changes in regulation or keep track of renewal dates can begin from a prepared template instead of a blank page. Anthropic supplies such templates through Claude for legal teams and calls them legal artifacts. Each one is ready to use and can be edited. Teams make the artifacts their own by asking Claude to adjust them and by bringing in their own data and plugins.